When a proposal to change the Model Context Protocol (MCP) has found a sponsor and reviewers are commenting informally on its ready-for-review pull request, the Specification Enhancement Proposal (SEP) carries the status `draft`. Once it is waiting in the SEP review queue or scheduled on the Core Maintainer agenda for formal review, its status is `in-review`. The author applies neither value. Both changes come from the SEP's sponsor, the Maintainer or Core Maintainer who represents the sponsoring group.